**Claude Code on Bedrock, error about content-type "text/event-stream". Meaning?**

Something between Claude Code and Amazon Bedrock is altering the response. The error begins like this:

```text
Bedrock streaming response has content-type "text/event-stream"; expected "application/vnd.amazon.eventstream".
```

Amazon Bedrock sends its streams in a binary event-stream format labelled `application/vnd.amazon.eventstream`. When a streaming response succeeds but reports any other content-type, Claude Code rejects it rather than trying to decode a body it can't read, and it does not retry the request. The message tells you that a gateway or proxy on the path is transforming either the streaming response body or its `Content-Type` header, so that intermediary is the place to investigate.